**Answering a call your environment can't run**

A `tool_use` block may name a desktop action that your application has switched off or doesn't implement. The right reply for that block is a `tool_result` with `is_error: true`. Errors shouldn't be the routine way to handle a known gap, though. Since every member is on by default, `zoom` included, an environment with no zoom images should remove it up front by setting `enabled` to `false` for `zoom`. That per-member setting lives in `configs` on the Claude API's `computer_toolset_20260801` entry.